Claude Managed Agents (CMA) is a hosted REST API, and no separate "CMA SDK" exists. You use it through the beta surface of the standard Anthropic SDK by creating agents, creating sessions and streaming events. In Python, the namespaces are `client.beta.agents`, `client.beta.sessions` and `client.beta.sessions.events`.

```python
from anthropic import Anthropic

client = Anthropic()
# client.beta.agents.create(...)           create an agent
# client.beta.sessions.create(...)         start a session
# client.beta.sessions.events.stream(...)  stream its events
```